Forty-eight identical rows for a single security sign-off appeared in the log store of a furniture-assembly marketplace. Its job runs every 5 minutes and reads the previous 4 hours each time.

Overlap is expected when reading Security posture activities from the Compliance API Activity Feed on Claude Platform: consecutive look-back runs cover mostly the same period, so deduplicating on `id` is required. Keep a set of stored IDs and write an activity to the security information and event management (SIEM) system only when its `id` is new:

```text
if activity.id is not in stored_ids:
  store(activity)
  add activity.id to stored_ids
```

The set can be pruned under one rule. The integration also runs a daily 15-day re-read and records the start time of each one that completes. Delete an `id` only if it was stored more than 16 days before the latest recorded start.